**A configuration change that an open thread ignores**

An admin edits the custom instructions or adds a skill or plugin, yet Claude carries on as before in an existing Slack thread. Those three settings were captured when the thread began and do not refresh while it runs. Had the admin added a connector or a domain rule instead, the running thread could have used it, since those are checked request by request. The dependable fix in Claude Tag is a fresh top-level thread, which sees changes of every kind.